Streams opened with `client.Messages.NewStreaming()` in the Anthropic Go SDK have no default cap on their total length, so one can stay open beyond 10 minutes. The SDK has two default limits per attempt. One is a 10-minute timeout for non-streaming Messages requests. The other is the default HTTP client's wait of at most 10 minutes for response headers, which applies to all Claude API requests. Neither one restricts how long a stream lasts. Silence does end a stream: once it has started, 5 minutes with no data makes it fail by default.